`phase-1-exploration/` is the folder for phase 1 of How We Claude Code, a workshop in Anthropic's anthropics/cwc-workshops repository. The phase is an interview-driven brainstorm, and its output is a product spec. The product being specified is a bill-splitting app that is link-based and needs no account.